Renaming a service account through the public beta Anthropic Terraform provider is not an in-place edit. Terraform handles a different slug as a replacement: it destroys the resource for this non-human identity and then re-creates it. Since `deletion_protection` defaults to `true` and blocks replacement, it has to be applied as `false` beforehand. The argument whose change triggers this destroy and re-create behavior is `name` on `anthropic_service_account`.